**Lawyer and non-lawyer users of the privacy-legal plugin, compared**

The privacy-legal plugin in Anthropic's claude-for-legal repository learns the user's role during its `cold-start-interview` skill. That one answer feeds the work-product header and the output framing of every skill in the plugin.

| | Lawyer | Non-lawyer |
|---|---|---|
| Header and framing | "ATTORNEY WORK PRODUCT" header | Research framing for attorney review |
| Legally consequential steps | The role question names no added checkpoint | Attorney-review checkpoints come first |

The feature set does not shrink for non-lawyers. The skill instructs Claude to tell them that triage, review of data processing agreements (DPAs), privacy impact assessments, responses to data subject access requests (DSARs), regulatory gap analysis and policy monitoring are all open to them. This notice is given a single time and is not repeated on each output.

Two things do change. Outputs arrive as research, not verdicts, so "cleared to sign" gives way to "here's what I found and here are the questions to ask before you sign." The plugin also pauses ahead of four named actions: sending a DSAR response, signing a DPA, submitting a data protection impact assessment (DPIA) to a regulator, and giving breach notification. At such a pause it asks whether an attorney has reviewed the matter, and it assembles a short brief so that the attorney conversation goes quickly.

The skill's script says of this notice, "This isn't a disclaimer." It draws a line between research, organization and structure, which the plugin is good at, and licensed legal judgment about a specific situation, which it says a tool can't give. The script adds that a few hours of a lawyer's time at the right moment is usually cheaper than the mistake.